**Q: Required env vars for the Long-Horizon Coding Agent Demo, leaving out secrets?**

A: The Long-Horizon Coding Agent Demo (GitHub repository anthropics/riv2025-long-horizon-coding-agent-demo, built for AWS re:Invent 2025 and now archived) lists six required variables that are not secrets:

- `PROJECT_NAME` selects the project to build, which is `canopy`.
- `BASE_BRANCH` names the branch holding the harness code, `main`. The harness is the system that runs the agent.
- `CLAUDE_CODE_USE_BEDROCK` is set to `1` to use the Bedrock endpoint.
- `AWS_REGION` is `us-east-1`.
- `AGENT_RUNTIME_ID` identifies the AWS Bedrock AgentCore runtime.
- `EXECUTION_ROLE_ARN` is the IAM role for the container.

A seventh required variable, `GITHUB_TOKEN`, is a secret and is fetched from AWS Secrets Manager at runtime.